**Planning seats for an Enterprise org. Which Claude Code metric helps?**

Activity trends. This organization-level metric on the Usage tab of Claude Code usage analytics gives a daily view of active users and sessions over time. Tracking it helps you understand when your team uses Claude Code most effectively, and it lets you make sure that seat allocation is adequate during peak periods.

On Enterprise plans, Owners, Primary Owners and Admins can view the analytics, which requires a Chat + Claude Code seat on usage-based plans or a Premium seat on seat-based plans. Team plan Owners and Primary Owners, along with Claude Console users in Admin, Billing or Developer roles, also have access. The Usage tab refreshes daily.